One rule protects two assets in a long Claude API session. If the harness never alters its system prompt or tool definitions after the session starts, and adds to `messages` only at the end, the prompt cache stays valid and so does the reasoning held in earlier thinking blocks. The overlap exists on models that run the preserved-thinking check, which ties a thinking block to its originating conversation. There, a change to `system`, `tools` or a prior message breaks cache and reasoning together.